**Plan mode in the Claude Agent SDK**

Plan mode instructs a Claude Agent SDK agent to produce a detailed execution plan without performing any actions. While in this mode, the agent analyzes the requirements, proposes solutions and outlines the steps. It does not modify files, execute commands or make changes. The mode is turned on with `permission_mode="plan"`. As of the Claude Cookbook chief of staff agent notebook (September 12, 2025), the feature still needed to be fully adapted for headless SDK applications.